The DM triage used by Steve Klementowski, Cyera's VP of AI, is a workflow he runs manually and described in Anthropic's Q&A on Claude at Cyera. It goes through his direct messages to check whether he has responded and whether he needs to. When a reply is needed, it researches his calendar, Google Drive, Notion, past call recordings and Snowflake, then drafts a response that he sends from Slack. He estimated the saving at about 30 minutes per run.